**Remote Claude Code policy on Bedrock, Agent Platform, or Foundry**

Organizations running Claude Code on Microsoft Foundry, Amazon Bedrock, or Google Cloud's Agent Platform have two routes for getting policy onto developer machines. One is local: a `managed-settings.json` file or OS-level plist or registry policy. The other is remote delivery of server-managed settings, which through the claude.ai admin console requires a Claude for Teams or Enterprise plan. To obtain it on these cloud providers, the organization runs its own Claude apps gateway, which serves settings to gateway sign-ins.